**An edit that gets refused as out of date**

Camille manages a translation agency and is refining the agent that drafts her project quotes. She sends a change to its instructions, and the request is rejected because of a version conflict.

An update to an agent in Claude Managed Agents is sent with a `version` value. The troubleshooting list in the launch-your-agent Claude Code skill, which helps founders build and iterate on such agents, covers this case under "Update rejected (version conflict)" and gives a fix in two steps:

1. Re-fetch the agent.
2. Retry the update with the current `version`.

For Camille, that means requesting the agent again, reading `version` from the fresh response, and putting that value in her update in place of the one she sent before. Then she sends the same change again.